**Can I discard a few junk turns between the summary and the tail?**

*Plan: summarize messages 1–30, throw away 31–34 (noisy retries), keep 35 onward.*

That gap breaks the rule the feature depends on. With Claude's on-demand compaction (beta `compact-2026-09-04`), the turns you keep must directly follow the messages that were summarized, with nothing skipped between them. This is the reason the compaction request carries exactly the `messages` of a request you already sent: everything appended after that request is the kept tail, and it starts right where the summarized part ends. If you want 31–34 gone, compact from a later request whose `messages` already included them, so they fall inside the summarized portion.